Raising the limit or continuing the response are the options when Claude's output runs into the token cap that the caller set on a Messages API request. A request sent with `max_tokens=1024`, for example, could be repeated with `max_tokens=4096`, or the cut-off response could be continued. These standard steps give way to the Resumable Messages steps when that beta feature is enabled on the request. The cap is the `max_tokens` parameter, and hitting it makes the response's `stop_reason` field read `"max_tokens"`.